**One client wants terms that differ from our house playbook. Am I right that the corporate-legal plugin lets me record that for just their matter, without touching the practice-wide playbook?**

Yes. The `matter.md` template in the matter-workspace skill (corporate-legal plugin, Anthropic's claude-for-legal repository) has a section headed "Matter-specific overrides". It is described as holding "any deviation from the practice-level playbook that applies to this matter and only this matter." The template gives three illustrative entries, covering a limitation-of-liability (LoL) cap, tone toward the other side, and governing law:

```markdown
- [e.g., "LoL cap: client requires 24 months, not house standard 12."]
- [e.g., "Tone: relationship-preserving — counterparty is a strategic partner."]
- [e.g., "Governing law: must be English law, not Delaware."]
```

These are sample entries, so you replace them with your own matter's deviations.